**I inherited a Claude endpoint and have to write an eval runner for it by Friday. What's the minimum I must learn from the code?**

Read the entry point, meaning the function, endpoint or script that turns a user input into the output that matters, until you know five things:

1. The model.
2. The provider being called: first-party Anthropic API, Claude Platform on AWS, Amazon Bedrock, Vertex AI or Foundry.
3. The system prompt.
4. The tools.
5. The form of the output: text, JSON, a tool trajectory or a file.

Pay particular attention to the provider, since all runner code, judge calls included, has to use that provider's client class and model-ID format.